A hobbyist organizing an online chess club copies video code written for a package install, but she loads the library with a plain script tag. The line that creates the client fails.

The two ways of loading the Zoom Video SDK for web expose different names. The Video SDK troubleshooting guide in the partner-built Zoom plugin for Claude (anthropics/knowledge-work-plugins) notes that the CDN build exports the global `WebVideoSDK`, not `ZoomVideo`. So `ZoomVideo.createClient()` fails unless the code defines `ZoomVideo` first, and the `.default` part is required:

```javascript
// NPM
import ZoomVideo from '@zoom/videosdk';

// CDN
const ZoomVideo = WebVideoSDK.default;  // Note: .default!

const client = ZoomVideo.createClient();
```

A project uses the line that fits its setup: the import from `@zoom/videosdk` with NPM, or `const ZoomVideo = WebVideoSDK.default;` with the CDN.